The `approved` status on a spend limit increase request in the Claude Enterprise Admin API means that the member's request for a higher usage credit limit was resolved with approval. It has three possible causes. An admin may have approved the request explicitly, which writes a per-user spend limit at the amount the admin supplied. Another admin action may have made usage credits available to the member, such as raising a seat-tier limit or enabling usage credit billing for the organization. Anthropic support may also have raised a limit on the organization's behalf. The API is in public beta for Enterprise plans with usage credits enabled.